**The full-run cost formula for a Claude eval**

The full-run cost formula projects the dollars for a complete Claude eval:

```
Full run = N cases × R reps × $C ~ $Y (range $Ylo-$Yhi)
```

N is the case count, R is the repetitions per case, and $C is the per-case cost measured in the pilot (the initial trial run). Showing the formula makes its assumptions inspectable. A change to N or R calls for a new estimate, and after the full run the measured cost replaces the projection.